**Exit code 0 versus 1 across Claude Code 2.1.321 to 2.1.323**

An exit code of 0 was what Claude Code 2.1.321 and 2.1.322 returned in one particular self-hosted case, after changing it from 1. Version 2.1.323 put the value back to 1. Anyone reading that exit status therefore sees different values depending on the version. The case is an on-demand self-hosted runner whose work order was superseded.